After a shopping agent shows its `checkout` card, something else finishes the purchase: a marketplace may hand off once per seller, a platform may offer a hosted checkout URL, or the app may use its own checkout route. The host can supply the URL at render time, or it can come from `StorefrontBackend.checkout_handoff`. How the card appears depends on the surface (UI, text-only channel, console, or headless): one that renders `ui` events is recorded as `components`, and one whose shell turns payloads into text as `text`. The surfaces question of `/scaffold-commerce-agent` in anthropics/commerce-agents settles all of this.